**A 30-day test run after regulatory-legal setup**

Thirty days is the lookback window for the first feed check that a new user of the regulatory-legal plugin is offered as a test. Alongside it comes an offer to index the user's policy library immediately. Both are proposals the user can accept, made after the config has been written. The instruction for Claude to make them appears in `/regulatory-legal:cold-start-interview`, the plugin's setup skill in Anthropic's claude-for-legal GitHub repository.